**Code review: arguments of an MCP prompt definition**

This review covers a Model Context Protocol (MCP) travel server on protocol version 2026-07-28. A prompt is a template that a user invokes, and `prompts/list` returns its definition. The submitted draft was:

```json
{
  "name": "plan-vacation",
  "title": "Plan a vacation",
  "description": "Guide through vacation planning process",
  "arguments": [
    { "name": "departureDate", "description": "Date" },
    { "name": "interests", "description": "Interests" }
  ]
}
```

**Shape.** The outline is right. A definition has a `name`, a `title`, a `description` and an `arguments` array, and each entry in that array has a `name`, a `description` and optionally `required`.

**`departureDate` is optional by accident.** An argument is optional unless `required` is `true`, and leaving the field out makes it optional. The trip needs a start date, so set the flag. `interests` can stay without it.

**The descriptions hide the format.** Prompt arguments carry no types, and every value arrives as a string. The `description` is the place to state what that string should look like, and "Date" says nothing about it.

The revision:

```json
{
  "name": "plan-vacation",
  "title": "Plan a vacation",
  "description": "Guide through vacation planning process",
  "arguments": [
    {
      "name": "departureDate",
      "description": "First day of the trip, as YYYY-MM-DD",
      "required": true
    },
    {
      "name": "interests",
      "description": "Comma-separated list of interests"
    }
  ]
}
```

**Follow-up suggestion.** Prompts support parameter completion, as resources do. The `completion/complete` method suggests argument values and returns them as an array, which helps users discover valid input. Consider supporting it when `origin` and `destination` arguments are added to this prompt.